**Q: I drew an app screen on paper and want something clickable to show my team. Can Claude do that, and do I have to go somewhere special for it?**

Claude Design is built for this: it turns ideas into working interfaces. You can start from a sketch like yours, from a screenshot, or simply from a description of what you want. Claude then builds an interactive prototype, which you can refine and hand off to your team. Going somewhere special is optional, because Claude Design works inside any conversation with Claude. It is also available as a dedicated space at claude.ai/design.